An activity picked up by a daily 15-day re-read of the Compliance API Activity Feed may carry a `created_at` from days earlier, although it is new to the security information and event management (SIEM) system. To raise an alert when such an `org_security_control_attestation_updated` activity arrives, base the rule on the moment the integration saved it rather than on `created_at`. The place to read about this way of alerting on attestation changes is the Anthropic page titled "Detect changes in Security posture".